**How to Start Task 5 of the initiating-coverage Skill**

These steps follow the Report Assembly workflow of the initiating-coverage skill, part of the equity-research plugin in Anthropic's anthropics/financial-services repository. They cover what Claude is told to do before writing the report.

1. Check that five input files exist:

```
[Company]_Research_Document_[Date].md        (Task 1)
[Company]_Historical_Financials_[Date].xlsx  (Task 1)
[Company]_Financial_Model_[Date].xlsx        (Task 2 with Task 3 tabs)
[Company]_Valuation_Analysis_[Date].md       (Task 3)
[Company]_Charts_[Date].zip                  (Task 4)
```

2. Unpack the charts first, which the workflow calls Step 1a. All contents of the zip go into a working directory such as `task4_charts/`. Confirm that 25-35 PNG files came out and that `chart_index.txt` is present.

3. Read the Task 1 and Task 3 markdown files with the Read tool.

4. Open the financial model with the XLSX skill and verify that these tabs exist: Revenue Model, Income Statement, Scenarios, DCF, Sensitivity Analysis and Comparable Companies. The workbook holds both the modeling tabs from Task 2 and the valuation tabs that Task 3 added, so all the quantitative data needed for assembly sits in that one file.

5. Build the report programmatically. The workflow tells Claude to use its DOCX and XLSX skills rather than copy and paste by hand or describe what should be done. The XLSX skill extracts tables from the Task 2 model, reads the Task 3 valuation tabs and pulls historical financials from Task 1. The DOCX skill converts the Task 1 markdown to Word formatting, inserts the Task 4 chart images, creates tables, formats text, headers, footers and page numbers, and adds hyperlinks.

The finished document is saved as `[Company]_Initiation_Report_[Date].docx`.